A `RuntimeError` raised while aliasing `httpx` to its fork `httpx2`, during an application's upgrade to `anthropic` Python SDK 1.x, points to import order: something loaded `httpx` or `httpcore` before the alias was set up. Running the alias twice is not the cause, because the second run does nothing. The remedy is to move `httpx2.alias_httpx()` ahead of every such import. This ordering fails:

```python
import httpx
import httpx2

httpx2.alias_httpx()  # RuntimeError: httpx was imported first
```